**Briefing for advisers who help campuses and agencies apply for EFS**

Clients in education and government use the same Verification Portal application for Enterprise Frontier Safeguards (EFS, in beta) as companies, with a few changes to the evidence.

Establish the client's type first. Every university adds an accreditation ID and may omit its registration number. A public university additionally cites a government web page naming it, and it needs neither a finance figure nor a majority owner. A public body cites such a page too and may drop the finance figure, majority owner and registration details. Registration details are still due from a separate legal entity or a government-owned or controlled lab, enterprise or fund. Should the portal ask an agency for a business check, the agency speaks to its account team or Anthropic support before starting.

Have the client request answers early, since most come from other teams. Security names a contact reachable 24/7, on the organization's email domain for Claude Platform. An applicant not yet verified in the portal provides a government ID and a selfie.

Entry depends on the platform. Claude Platform clients sign in at https://portal.anthropic.com/programs/efs-application with a Console account, choosing **Company or organization** for a new one, and select their organization. Clients on Claude Platform on AWS or Claude Models on Google Cloud (Anthropic managed) can enter only through **Open Verification Portal** at https://platform.claude.com/settings/grants, followed by **Apply** on the **Enterprise Frontier Safeguards** card. **Start application** comes next for all.

The decision arrives by email, which might not reach clients on those two cloud platforms, so they also check the portal. Clients intending to accept the EFS terms spend the wait preparing for the program requirements, which can be slow to meet.